A microbiology lab wants Claude to run its sequence-comparison pipeline, which was built on a workstation with a newer Python release and holds an 8 GiB matrix in memory. Checking it against the runtime of Claude's code execution tool shows what has to change. The tool runs in a Linux-based container on x86_64 (AMD64), designed for code execution with a focus on Python, and the Python version is 3.11. Its resources are 5 GiB of RAM, 5 GiB of workspace storage and 1 CPU.

The 8 GiB matrix exceeds the memory limit, so the comparison has to be processed in pieces. Syntax newer than Python 3.11 must be rewritten, inputs and intermediate files together need to fit in 5 GiB of disk, and the job has a single CPU to work with.